When a portfolio company cannot produce a clean customer list, the work to do first is a data cleanup, with AI coming afterward. The reasoning is that data, rather than models, is almost always what limits AI at such a company. Claude is directed to deliver that verdict in plain terms. This is the position of the ai-readiness skill, which Anthropic includes in the private-equity plugin of its financial-services repository on GitHub to rank AI opportunities across a portfolio.